Two separate questions get answered when a Claude Messages API request points at a file stored with the Files API. What kind of content is it? That answer sits at the top level of the block, as `"image"` for pictures or `"document"` for PDFs and text documents. Where does the content come from? That answer is nested in `source`, as `"file"` together with a `file_id`. A Python block for an uploaded PDF shows both:

```python
{
    "type": "document",
    "source": {"type": "file", "file_id": uploaded.id}
}
```

Each answer is stored in a field named `type`, so check which level you are editing.